**Briefing: The Subtext plugin in the Claude marketplace**

Subtext is a plugin listed in the Claude marketplace on claude.com. Its page sits at claude.com/marketplace/plugins/subtext, among the marketplace's plugin listings, and carries the label "Anthropic verified" beside the plugin's description.

The listing describes the plugin's purpose in one line: "Review Subtext session recordings and manage privacy rules". That line names two jobs, each with its own verb and its own object.

- **Reviewing session recordings.** The recordings in question are Subtext session recordings, so the name Subtext applies both to the plugin and to the recordings that it is used to review.
- **Managing privacy rules.** The same plugin is also used to manage privacy rules, which the listing places alongside recording review as the second stated function.

Apart from the name, the verification label and the description, the Subtext page includes an entry headed "Plugin source" with a link that reads "View source".

| Item | Detail |
|---|---|
| Name | Subtext |
| Type | Plugin |
| Listed in | Claude marketplace |
| Address | claude.com/marketplace/plugins/subtext |
| Label | Anthropic verified |
| Stated uses | Reviewing Subtext session recordings; managing privacy rules |